Finding and reading Airtable data from a Claude conversation is handled by tools that include `search_bases`, `list_bases`, `list_tables_for_base`, `get_table_schema` and `list_records_for_table`. Creating or changing data falls to six others, a create and an update tool each for tables, fields and records: `create_table` and `update_table`, `create_field` and `update_field`, and `create_records_for_table` and `update_records_for_table`. Both groups belong to the Airtable connector listed in the Claude marketplace.